For months, Dana ran a shell script built around `claude -p` to tidy up her team's repository. She rewrote it in Python with the Claude Agent SDK, sent the same prompt, and now the agent acts differently than the script did.

The cause is a difference in defaults. `claude -p` uses the Claude Code system prompt unless told otherwise. The Agent SDK, when no system prompt option is set, uses a minimal prompt that covers tool calling and drops the rest, including the security and safety instructions. Anyone moving from the CLI to the SDK who wants matching behavior has to request the `claude_code` preset explicitly:

```python
options=ClaudeAgentOptions(
    system_prompt={"type": "preset", "preset": "claude_code"},
)
```

In TypeScript, the same fix is `systemPrompt: { type: "preset", preset: "claude_code" }` inside the `query()` options.